Enumerating the versions of a skill with `GET /v1/skills/{skill_id}/versions` on Claude Models on Google Cloud (Anthropic managed) is not authorized by `skills.list`, which covers `GET /v1/skills` alone. It shares an IAM permission with `GET /v1/skills/{skill_id}`, `GET /v1/skills/{skill_id}/versions/{version}` and `GET /v1/skills/{skill_id}/versions/{version}/content`. The three predefined roles, `roles/claude.viewer` among them, hold `skills.list` as well as this shared permission, `skills.get`.